**Changing tools mid-session without breaking preserved thinking**

Rewriting the `tools` list during a conversation counts as an edit on Claude models with preserved thinking, like Claude Fable 5.1 and Claude Haiku 5.5, because the Claude API checks replayed thinking against the tool set that produced it. Harnesses meet this when they learn a tool partway through a session, when a tool's definition changes under the same name, or when a connector lists its tools again. An append-only form for all three cases comes with the beta `inline-tools-2026-09-15`, on platforms where it is available, which should be confirmed first.